**Q: What causes `error C2027: use of undefined type 'ZOOMVIDEOSDK_NAMESPACE::IZoomVideoSDK'`?**

This error comes from a missing include or a missing namespace in a Zoom Video SDK for Windows project, according to the Build Errors Guide in the Zoom plugin of Anthropic's knowledge-work-plugins repository. The guide's fix has two parts. Include the header `zoom_video_sdk_interface.h`, and then bring in the SDK's namespace in one of two ways: the statement `using namespace ZOOMVIDEOSDK_NAMESPACE;` or the line `USING_ZOOM_VIDEO_SDK_NAMESPACE`. The two namespace forms are alternatives, so choose either one.

```cpp
#include "zoom_video_sdk_interface.h"

// Use namespace
using namespace ZOOMVIDEOSDK_NAMESPACE;
// Or
USING_ZOOM_VIDEO_SDK_NAMESPACE
```